**Post-incident review: a research agent on the Claude API stopped short of its report**

*What happened.* An agent with six tools was asked to survey supplier catalogs and write a comparison. After a long series of lookups, it had no context left and the comparison was never written.

*Cause.* Tool use draws on the context window in two ways, through tool definitions and through accumulated `tool_result` blocks. Either many tools or many turns can use up the window before a task completes. Six definitions were a minor share here. The history held hundreds of intermediate results, each useful when it arrived and most of them unnecessary by the end.

*Missed signal.* Conversations had been getting longer for weeks. For a high-volume agent, the point to add context editing is when individual conversations run long enough that the early results stop being relevant. This agent had passed that point.

*Fix.* The team added context editing, which removes old `tool_result` blocks from the conversation history after they have done their job. The agent can now shed stale lookups and keep working in the same conversation, with no restart.

*Related option.* The review also covered programmatic tool calling, in which Claude writes one script that Anthropic's code execution sandbox runs. The two features differ in timing. Results of calls made inside the script never enter the history at all, while context editing clears results that are already there. Many of this agent's lookups were spread across separate steps of a long loop rather than forming one scriptable chain, so context editing was the closer match.